**Input reduction can add work elsewhere**

Input-reduction techniques on the Claude API include trimming the prompt, deferring content with tool search or skills, and adding tools that return only the data a task needs. None is a guaranteed gain. Each can add a call or add tokens somewhere else, and the model may spend turns fetching material that it previously read inline. An eval should decide which of these techniques to keep.